A beekeeping app is about to gain a feature that lets members store hive-inspection guides for Claude to consult. The developer's TypeScript project still pins an old release of `@anthropic-ai/sdk`, and she isn't sure whether file storage needs some preview flag switched on.

She needs Claude Platform's Files API, which stores a file so that Messages API requests can refer to it by `file_id`. The API has left beta, so requests carry no beta header. What it does need is SDK 0.119.0 or later, so the pinned version has to be raised first. After that, the methods sit at `client.files` on an ordinary `Anthropic` client:

```typescript
import Anthropic, { toFile } from "@anthropic-ai/sdk";
import fs from "fs";

const client = new Anthropic();

const uploaded = await client.files.upload({
  file: await toFile(fs.createReadStream("hive-guide.pdf"), undefined, {
    type: "application/pdf",
  }),
});
```

Amazon Bedrock and Google Vertex AI don't offer the Files API.